**Listing organization webhook endpoints and deleting one**

Listing an organization's connectors or telemetry destinations in Anthropic's Python SDK produces a `SyncPageCursor`, but listing its webhook endpoints produces a `SyncPage`, specifically `SyncPage[BetaOrganizationWebhookEndpoint]` from GET /v1/organizations/webhooks. Removing an endpoint takes its `webhook_endpoint_id`, sends DELETE /v1/organizations/webhooks/{webhook_endpoint_id}, and yields a `BetaDeletedOrganizationWebhookEndpoint`. With `client` as the SDK client, these beta operations are `list(**params)` and `delete(webhook_endpoint_id)` on `client.beta.organization.webhooks`.

```python
webhooks = client.beta.organization.webhooks
webhooks.list()                       # SyncPage[BetaOrganizationWebhookEndpoint]
webhooks.delete(webhook_endpoint_id)  # BetaDeletedOrganizationWebhookEndpoint
```